**Stuck on a Claude question. Who can I ask?**

*I've read what I could find about the Claude API and still can't work something out. Is there a help desk or a forum of some kind?*

Anthropic points people with questions about Claude to two places. One is its support team, reachable at https://support.claude.com/. The other is the Discord community, which you can find through https://www.anthropic.com/discord.

Some common questions already have a dedicated Claude Platform page that may answer them. Choosing a model helps you set criteria and pick a model for your use case. Pricing lists complete rates, including batch discounts and prompt caching. Model deprecations gives lifecycle status and retirement commitments for every Claude model, and the Quickstart covers a first API call.